**Scoping a security review by delivery mode**

Security reviewer Jonas is assessing a Model Context Protocol (MCP) server that lets agents ask periodically for new alerts. It never calls out to client addresses. He needs to know which risks on his checklist apply.

The threat model of the MCP Events Extension (SEP-3415, created 2026-10-05, status Final) splits by delivery mode. Payload threats (prompt injection, exposure of sensitive data) and authorization threats (unauthorized subscription, treating receipt as authority to act) apply to all three modes: poll (`events/poll`), push (`events/stream`) and webhook (`events/subscribe`).

The remaining threats, including SSRF, reflection DDoS, forged deliveries and replay, are specific to webhook mode, the only mode that makes outbound requests to client-supplied URLs. For this poll-only server, Jonas reviews payloads and authorization, and he adds the rest if webhook delivery is offered later.